**OpenTelemetry on Amazon Bedrock versus bedrock-runtime**

*I assumed one of the two Bedrock options had fuller Claude tracing than the other, maybe including Managed Agents. Which one should I choose to get it?*

That assumption doesn't hold, because the two have the same OpenTelemetry coverage. Amazon Bedrock and Amazon Bedrock (bedrock-runtime) each support tracing for the Messages API, on all models. Neither one lists Managed Agents as supported for tracing, so moving between them won't add it. If spans from Managed Agents sessions are a requirement, look at the platforms where that tracing is listed as available: Claude Platform on AWS, the Claude API, and Claude Models on Google Cloud (Anthropic managed).